**Q: I'd like to gather my files before running the claude-for-legal law-student setup. Which kinds of material will it ask for?**

The materials intake in `/law-student:cold-start-interview` opens with one request to paste or link anything you have, then walks through four categories. Outlines covers past outlines in any subject, flashcard decks, and how you outline (format, depth, rules-only or rules plus cases). Graded work covers essays with professor feedback, old papers, and midterms or practice exams that carry a grade. Exam prep materials covers old exams, current syllabi, reading assignments or casebooks, MBE question sets with answer explanations, and bar prep course outlines if you're at that stage. Class specifics covers anything a professor has said about what they emphasize, plus study group outputs you trust.